**Q: I'd like to build a little inventory agent on Claude. I figured it can only think once, before its first tool call, and then starts fresh each turn. True?**

That's mistaken on both points. An agent that combines thinking with tools on the Claude API can reason between tool calls, and it can carry its reasoning from one turn into the next. A small inventory agent suits this pattern.

The reasoning arrives in thinking blocks, so store them with their whole signatures and send every assistant turn back unchanged, `redacted_thinking` blocks too. You can't write a thinking block by hand. Which earlier blocks are kept depends on the model. With adaptive thinking, Claude skips thinking on requests it can answer directly, so your agent should handle responses that have no thinking block.